The Cyber Verification Program is an Anthropic program that the company mentioned on August 21, 2026, when it announced Claude Mythos 5 in Claude Security. Anthropic said then that it was sharing plans to expand the program. The expansion was presented as a plan, and it appeared in the same sentence as the launch of a $35M fund to help secure open-source software.